A 429 error from the Claude Messages API describes which rate limit was exceeded when a model class goes past its requests per minute (RPM), input tokens per minute (ITPM) or output tokens per minute (OTPM). Passing any one of the three is enough. The same status can also follow a sharp increase in usage, through ramp limits that cap how fast token usage grows. When a `retry-after` header is present, its value is the number of seconds to wait before trying again.